**Q: Can I attach a KMS key from another AWS account, or a multi-Region key, to a workspace on Claude Platform on AWS?**

Neither will attach. On Claude Platform on AWS, a customer-managed encryption key (CMEK) has to be enabled, single-Region, and located in the same AWS account and the same region as the workspace.

Your own permissions matter as well. The principal you're signed in as must have these three on the key:

- `kms:DescribeKey`
- `kms:Encrypt`
- `kms:Decrypt`

A key in the wrong state or location, or a missing permission, shows up as a failure when you attach the key, because this platform has no separate **Verify** step.